**Q: I attached a report full of references to a Claude Managed Agents session and asked the agent to open each one. Every call came back `url_not_in_prior_context`. Is the attachment broken?**

The attachment isn't the problem. On October 7, 2026, `web_fetch` in Claude Managed Agents was restricted to URLs that had already appeared in the session, and an attached document isn't a place that counts. Neither are the agent's system prompt, Claude's own output, or the output of tools such as `bash`, `read`, or an MCP tool. For a URL seen only in those places, the agent receives a `url_not_in_prior_context` error result.

Having the agent print the links with `bash` or `read` won't help, since that is tool output. Copy the URLs into the text of a `user.message` event instead.